A sole in-house lawyer at a robotics startup, Luca, is stuck on a clause of the EU AI Act that can be read two ways. His CEO wants a definite answer by Friday, and he hopes an AI tool can settle it.

The reg-gap-analysis skill in Anthropic's claude-for-legal repository will not settle it for him, because it does not interpret ambiguous regulatory language authoritatively. The skill notes that the EU AI Act in particular has significant interpretive questions that aren't resolved yet.

For genuinely ambiguous text, Claude is instructed to do three things: say that the text is ambiguous, state the conservative read, and flag the point for outside counsel if the issue is material. Luca can then tell his CEO that the clause calls for judgment, show the cautious reading, and send the question outside if it is material.